Counsel for a retailer with stores in several states has to write a new workplace policy. Meanwhile HR has revised the employee handbook, and he can't tell whether the edits disturb the state-specific add-ons.

Anthropic's Claude for Legal addresses both tasks in its employment-legal plugin. For the new policy he runs:

```
/employment-legal:policy-drafting
```

This drafts an employment policy with state supplements, the state-specific add-ons that accompany the main text.

The handbook question belongs to a skill called handbook-updates. It diffs the handbook changes, showing what differs between versions, and flags their impact on state supplements. Unlike policy-drafting, handbook-updates has no slash command, so he won't find a command to type for it. The policy and the flags are drafts for attorney review, not legal conclusions.